A scheduled export is the third build path in the build-connector skill of Anthropic's Small Business plugin. It applies when a tool is neither in the Claude connector directory nor on Zapier, but can email or drop a file on a schedule. Setup has three steps: configure a daily export to a specific address, watch that inbox for the file, then parse and use it. The skill calls the path "underrated" and often strictly better than a live integration for a once-daily need.